**Will `cost_type` shrink my date range?**

*Someone warned me that any extra `group_by[]` entry on a per-project cost report kills the long date range. I need `cost_type`. Am I stuck?*

You aren't. In the Usage and Cost Analytics API, the limits on grouping by project or project tag (beta, header `analytics-usage-cost-2026-08-24`) tighten only when the request includes "another dimension", and four things are exempt from that label: `claude_project_id`, project tags, `cost_type`, and `token_type`. This grouping keeps the 31-day range at daily or unset buckets:

```
group_by[]=claude_project_id&group_by[]=cost_type
```

Everything else counts, with `model` as the usual example. Add one and the longest range falls to 3 days with `time_bucket_width` at `1d` or unset, still with up to 5 project tags, while `1h` and `1m` stop being supported.